A registration that outlives its command widens the window in which its id is worth presenting, according to the README of Anthropic Sandbox Runtime (srt). Any sandboxed process holding another running invocation's id gets the hosts allowed to that invocation, so commands running side by side in one session are not walled off from each other by this feature. It only attributes connections. For that reason the README says to call `registerCommandNetworkLists` immediately before the spawn and `unregisterCommandNetworkLists` when the child exits or never started, which keeps each per-command network allow list short-lived.